The `signature` on a Claude API thinking block is an encrypted copy of the complete thinking, and the API puts it to two uses. It confirms that Claude authored the block, and it brings the reasoning back when the block is included in a later request. Changing the `display` setting has no effect on it, since the value is the same under every `display` option. Treat it as opaque: code shouldn't parse it or rely on how long it is.